A procurement specialist, Arjun, is tired of comparing very different license agreements from vendors whose tools work with the Model Context Protocol (MCP). He thinks the project could save buyers time by recommending one common set of licensing and sales terms, and he starts drafting a proposal.

The project is not the place for it. Under the MCP Antitrust Policy, the project shall not promote standardization of commercial terms, and the policy names terms for license and sale as examples. What the project may establish are standards, technical requirements and specifications. Arjun's draft asks for uniform commercial terms, which is precisely what the project is barred from promoting. He sets the proposal aside and goes on comparing each vendor's agreement himself.